**What is `CLAUDE-SECURITY-PRECONDITIONS.md`? Claude offered to write it while I was making a threat model.**

It's an optional file from the Claude Security plugin's `/claude-security:threat-model` command in Claude Code. The choice comes up when a scan report exists. If you accept, Claude writes `CLAUDE-SECURITY-PRECONDITIONS.md` in that report's folder, and the file gives one of three labels for each finding's preconditions:

* `met`
* `not met`
* `not shown`

Those labels describe what appears in the sources that Claude read: your code, the scan report, and any folders, connectors, or pasted text that you allowed. Keep in mind that connector content and pasted text can mislead Claude.